`pause`, `unpause` and `archive` are the three lifecycle methods on `client.beta.deployments` in the Claude API's Python SDK. They act on a scheduled deployment, the Claude Managed Agents (beta) resource that starts agent sessions on a cron schedule. Each method takes the ID of an existing deployment:

```python
client.beta.deployments.pause(deployment.id)
client.beta.deployments.unpause(deployment.id)
client.beta.deployments.archive(deployment.id)
```

Every one of these changes emits a webhook event from the Deployment events group, so an application can respond when a deployment's state changes and has no need to poll. Of the three, only `archive` is terminal.